**Hi! We'd like to set up and edit Claude Tag's Slack channels from a Rust tool. Which client methods should I be looking at?**

Look at the beta resource `client.beta().organization().claude_tag().slack_channels()` in the Anthropic Rust SDK. To create a Claude Tag Slack channel, call `create(SlackChannelCreateParams)`, which sends `POST /v1/organizations/claude_tag/slack_channels`.

Working with an existing channel uses the path `/v1/organizations/claude_tag/slack_channels/{id}`. `retrieve(SlackChannelRetrieveParams)` reads it with `GET`, and `update(SlackChannelUpdateParams)` edits it with `POST`. All three methods give back the same type once awaited, `BetaClaudeTagSlackChannel`, so your tool can handle created, fetched and updated channels with one piece of code.